Someone routing requests between Haiku, Fable and Mythos models can get an input token estimate on each before choosing. The Haiku IDs that allow this are `claude-haiku-4-5-20251001` and `claude-haiku-5-5`; the Fable IDs are `claude-fable-5`, `claude-fable-5-1` and `claude-fable-5-2`; the Mythos IDs are `claude-mythos-preview`, `claude-mythos-5`, `claude-mythos-5-1` and `claude-mythos-5-2`. All nine appear among the supported models for Claude Platform's token counting feature.